**Does confirming someone else's bug report count as contributing to MCP, or is it just noise?**

It counts. Reproducing reported bugs is one of the ways the Model Context Protocol (MCP) project asks people to help, and it doesn't require you to author a fix or any other change. To find reports about the specification or docs, read the open issues in the `modelcontextprotocol/modelcontextprotocol` repository on GitHub. Bugs in an MCP SDK or tool are filed in that SDK's or tool's own repository within the `modelcontextprotocol` organization, so look there if you work with a particular SDK. Pick a report and try to trigger the same behavior yourself. Keep usage questions out of the repositories, since the project stopped taking them there because of spam.